**Do I have to send version or beta headers when updating a service account's workspace membership?**

Neither is mandatory. The Update Service Account Workspace Member endpoint in the Claude API's beta organization API lists two headers, and both are optional: `anthropic-version`, which is a string, and `anthropic-beta`, which is an array of `AnthropicBeta` values. A typical curl call to `POST /v1/organizations/workspaces/{workspace_id}/service_accounts/{service_account_id}` includes the version header and omits the beta one:

```bash
-H 'anthropic-version: 2026-10-21'
```

Authentication, by contrast, is not optional. The request must carry an OAuth access token with the `org:admin` scope, and an Admin API key is not accepted in its place.